**The External Storage ID as the argument to `activate` (Python)**

`activate`, on `client.beta.organization.external_storage` in the Anthropic Python SDK, takes one argument: the ID of an External Storage, which is Anthropic's record of your bucket under Enterprise Frontier Safeguards (beta). The call asks Anthropic to check your setup, and those checks run while the request is in progress.

```python
client = anthropic.Anthropic()

storage = client.beta.organization.external_storage.activate(
    "estrg_01SDCCSbTxrXDpWc1phhtcfK"
)

print(storage.status.type)
```

The last line prints the status, which is `available` if everything passed.